**Is `AWS_REGION` the only way to tell the Claude Platform on AWS SDK client its region? I'd prefer to see it in code.**

No, the client also takes the region at creation. In Python the option is `aws_region`:

```python
from anthropic import AnthropicAWS

client = AnthropicAWS(aws_region="us-west-2")
```

Other SDK languages name it differently. TypeScript and PHP use `awsRegion`, and Go uses `AWSRegion`. Java and Rust both set it with `.region()`, while C# uses `AwsClientOptions.AwsRegion`. Passing the option is an alternative to setting the `AWS_REGION` environment variable. A Claude Platform on AWS workspace is bound to a single AWS region, so the value should be your workspace's region, with `us-west-2` above serving only as an example.